**Lecture excerpt: when the answer from Claude should be a tool call**

Picture a logistics company where a dispatcher types, "Put the Lisbon pallets on tomorrow's truck." Somewhere behind that sentence sit a shipments database and an internal routing API. On the Claude API, tool use is what joins the two sides. It carries a natural-language request to the existing system that can fulfill it, whether that system is a database, an internal API or a filesystem. You describe each operation with a schema, and Claude replies with a structured request that your code executes.

Notice what the schema buys you. The routing API wants particular fields, say a shipment ID and a truck ID. A tool schema enforces a JSON object with those fields. A paragraph that mentions the same two values somewhere in its sentences gives no such guarantee of shape.

That leads to a test you can apply to your own code. Search it for regular expressions aimed at Claude's text. If one of them extracts a decision, such as which truck was chosen, you are rebuilding structured intent from free-form output. The decision should be a tool call, with its structure written into the schema.

Now the opposite error. The same dispatcher asks for a summary of a pasted email, a Portuguese translation or a general-knowledge fact. Claude can answer those from training alone, so a tool is the wrong choice. Two other cases rule tools out: a one-shot question with no side effects, where nothing needs running, and a trivial response whose time would be dominated by tool-calling latency.